**Design note: storing refresh tokens for Sign in with Claude**

Our app lets people sign in with their Claude account and needs fresh ID tokens later without sending them through sign-in again. This note settles how we store the tokens that make that possible.

*Status of the feature.* Signing in with Claude is a Beta Service. It is prerelease software, covered by our agreement with Anthropic (for example, the Commercial Terms of Service) and by the Service Specific Terms. Endpoints, parameters and behavior can change during the beta, and it might not be suitable for production use.

*What we are storing against.* Anthropic records a lasting link between an app and a user's Claude account as a sign-in connection. The connection is what lets the app obtain new ID tokens without another sign-in. It exists only if the user approved offline access, the permission that lets an app keep its access, so our sign-in flow has to ask for it. A sign-in without offline access creates no connection. Tokens from the approving sign-in, and from every refresh after it, belong to the connection.

*One record per user.* We request only sign-in scopes. For such sign-ins the connection belongs to the user rather than to an organization, and a user has at most one with our app. We therefore key the stored token by user, not by organization.

*Overwrite, never append.* A returning user affects the record in one of two ways:

| Later sign-in | Connection | Our storage |
| --- | --- | --- |
| With offline access | Same ID, new scopes, earlier tokens end | Replace the refresh token with the newest one |
| Without offline access | Connection and tokens unchanged | Leave the record alone |

*Ending the link.* Either side can unlink the app: we can, and so can the user.